Extra usage is all that the cost data covers when a Claude Enterprise organization is on a seat-based plan. Organizations on consumption plans are the ones for which the beta was opened, per Anthropic's announcement of May 7, 2026. Both conditions apply to the four endpoints that return token usage and USD cost in the Claude Enterprise Analytics API.